**Q: I'm building a small weather bot on the Claude Agent SDK, and honestly it doesn't need files or a shell or any of that. Can I make my own tools the only ones Claude has?**

Yes. Pass an empty array to the `tools` option. With `tools: []`, all built-in tools are removed from Claude's context, so Claude can only use your MCP tools, including the custom tools you register through the SDK's in-process MCP server. This TypeScript example assumes `weatherServer` was created with `createSdkMcpServer()`:

```typescript
options: {
  tools: [],
  mcpServers: { weather: weatherServer },
  allowedTools: ["mcp__weather__*"]
}
```

The empty array changes availability, meaning what Claude can see. It does not approve anything. The `allowedTools` wildcard `mcp__weather__*` is what pre-approves the tools that the `weather` server exposes.